Meeting agendas for a coworking space are drafted by a Go tool that takes in ready-made prompt messages and converts them for Claude with the SDK's `mcp.ToMessage`. One template contains a message whose role is neither the user nor the assistant. It used to pass through the conversion, and now the conversion fails on it.

The behavior changed between major versions of the Claude API's Go SDK. In v1, `mcp.ToMessage` copied any role it received into the resulting message. In v2, which sends API version `2026-10-21`, the function accepts two roles only, `user` and `assistant`. For every other role it returns an `*mcp.UnsupportedValueError`.

The developer should check the error from each `mcp.ToMessage` call and decide what to do with an `*mcp.UnsupportedValueError`, for example correcting the template's role or skipping that message.